**Keep or remove fast mode during a migration**

Two checks decide whether fast mode survives a move from Claude Opus 5. If the workload runs in Claude Managed Agents, take out `speed: "fast"`. If it uses the Messages API, retain the setting only when fast mode is listed as available for the target model, as it is for Claude Fable 5.2 on the Claude API. No header is required in that case: `fast-mode-2026-02-01` can be dropped for `claude-fable-5-2`, and leaving it in causes no failure.